**Admin briefing: unified Claude is the default on Amazon Bedrock, Google Cloud, and Microsoft Foundry**

**What changed.** According to Anthropic's Claude changelog, unified Claude, which combines chat and Claude Cowork, is now generally available in current versions of Claude Desktop and is switched on by default. This applies to organizations that use Amazon Bedrock, Google Cloud, or Microsoft Foundry.

**How the default takes effect.** The change works through a Claude Desktop setting named `desktopHome`. When an admin has left `desktopHome` unset, it now reads as `standard`, and `standard` turns unified Claude on.

**Who should look closely.** An organization whose configuration had chat on and Cowork off is directly affected, because its users now get Cowork as well as chat.

**Where the controls are.** Admins have two ways to control unified Claude. One is the Unified Claude switch in the Enterprise Admin Console. The other is the `desktopHome` setting itself, which can be delivered through MDM (mobile device management) or through a bootstrap server.

**A second setting to check.** Anthropic's advice covers two retention settings, one named for chat sessions and one for Cowork sessions. Admins who set `chatSessionRetentionDays` should set `coworkSessionRetentionDays` too. A review of the change should therefore cover the value of `desktopHome` and whether both retention settings are present.